**I'm on Max and I pinned my default mode in Claude Code a while back. When auto mode becomes the default on August 14, that gets overwritten, right?**

No, it doesn't. Anthropic's changelog announcement says that if you have pinned a default mode, nothing changes for you when new Claude Code sessions on Pro, Max, and Team plans start running in auto mode from August 14.

Anthropic describes a second case separately: users who chose a different default themselves. Those users may see a one-time prompt asking whether they would like to switch to auto mode. The wording is that the prompt "may ask," so it is described as a possibility, and it appears once.